A help-desk technician at a research institute gets a ticket: on a Windows PC, Claude Science never shows its window at first launch and reports that it couldn't set up the app window engine. Other websites load normally on that PC.

The first launch of the Claude Science desktop app on Windows downloads that engine, about 150 MB, from `downloads.claude.ai` before the window appears. The error usually means the app couldn't reach that domain. The technician checks the PC's internet connection, and because the PC is on a corporate network, asks the network side of IT to allow `downloads.claude.ai`. She also notes on the ticket that this desktop app has closed: access ended on December 16, 2026 (January 8, 2027 for Enterprise), and Claude Science is now in Claude.